**Q: New to this. In my Claude chat app, the backup model answers after a refusal, but the user's next message goes right back to the first model. Doesn't the fallback middleware remember who answered?**

It remembers only through a state object that you supply. Client-side fallback is the beta SDK middleware on Claude Platform that retries a refused request on the models you list, and the state object is where it records which model answered.

Pass the same state object with each request of the conversation. If you leave it out, nothing holds that record, and every turn starts at the first model again, which is the pattern you describe. Keep the object available for the life of the conversation so that each later request can carry it.